Midway through setting up her company's own encryption key, a developer on a travel-itinerary product gets a chat message suggesting a name to paste in as the party allowed to use the key. She isn't sure whether to trust it.

She should ignore it. For customer-managed encryption keys (CMEK) on Claude Platform on AWS, the AWS KMS key policy gives access to one AWS service principal, `aws-external-anthropic.amazonaws.com`. Use only the name published in Anthropic's documentation, never one sent by email or chat. In the policy's service statements, the principal looks like this:

```json
"Principal": {
  "Service": "aws-external-anthropic.amazonaws.com"
}
```

This entry names the service that the statement lets reach her key, so she should compare it character by character with the published name before saving the policy.